Hannah administers an Azure subscription for a publishing firm. A developer's Claude workflow on GitHub fails with an authentication error, and he asks her to paste a permanent cloud key into the repository to get past it.

That workaround skips the likely cause. With a cloud provider, Claude Code GitHub Actions authenticates using the workflow's OpenID Connect (OIDC) token, which GitHub issues and the cloud exchanges for credentials, so no long-lived cloud credential is stored in the repository. Authentication errors on Microsoft Foundry, Amazon Bedrock, or Google Cloud's Agent Platform usually mean this OIDC setup is misconfigured.

Hannah and the developer review three things:

1. The workflow includes the `id-token: write` permission.
2. The repository condition in the cloud-side trust configuration matches the repository exactly.
3. The secret names in the workflow match the ones added, which for Foundry are `AZURE_CLIENT_ID`, `AZURE_TENANT_ID`, and `AZURE_SUBSCRIPTION_ID`.